# Annotated timeline: one long Claude Sonnet 5.5 turn with a person watching

This timeline follows a data-cleanup task at `high` effort. Claude Sonnet 5.5 has a tool for messaging the user, and a harness (the program running the tool loop) manages each request.

**Setup.** The team has deleted "hold all findings for the final response" from the system prompt, because such lines hold updates back. The prompt now asks for one line on the planned action before the first tool call and a brief recap at the end. Claude Sonnet 5.5 follows requests like these, which are most useful in human-in-the-loop work.

**Start.** The model states its plan in a line and calls its first tool.

**Five quiet steps.** The harness counts consecutive tool-calling steps that give the user neither text nor a progress update. Five is this team's threshold. After the latest tool results it appends a turn-scoped system message (in beta):

```text
The user hasn't heard from you in a while: say in a few words what you're doing, then continue.
```

Under these conditions the reminder brings updates more often and trims the longest silences, and task quality shows no measurable change.

**The user interrupts.** They type "leave the 2023 rows alone." The harness adds those words as a text block in the user message that carries the `tool_result` blocks, after the final one. Any harness notice due on that step would follow in its own mid-conversation system message, never in the block holding the user's words.

**Later requests.** The earlier reminder remains in the history, so the prompt cache and preserved thinking stay intact. If the turn kept quiet, the harness would stop after two or three reminders, since Claude Sonnet 5.5 can take frequent harness text after tool results for prompt injection.

**Finish.** The model delivers the recap.